A team running a travel-planning assistant wants old itinerary chatter condensed early, ideally after about 20,000 tokens or every thirty messages. Neither rule can be expressed with threshold compaction, the beta Claude Messages API feature (header `compact-2026-01-12`) that automatically replaces older context with a summary.

The `trigger` parameter of the `compact_20260112` edit decides when summarizing begins. Its only supported type is `input_tokens`, so a message count is not an option, and `value` has a floor of 50,000 tokens. Left unset, `trigger` is `{"type": "input_tokens", "value": 150000}`. The earliest setting available to the travel team is therefore this edit, placed in `context_management.edits`:

```json
{
  "type": "compact_20260112",
  "trigger": {"type": "input_tokens", "value": 50000}
}
```